**Labeled files affected by a folder move, copy, or delete**

A document with a blocked Microsoft Purview label can still be swept up in an action on the folder that contains it. If Claude deletes, copies, or moves the whole folder, the local Microsoft 365 connector in Claude Desktop doesn't look at the labels of the files within. Administrators who rely on the connector's label list, `sensitivityLabels`, should count folder contents among the things it leaves unchecked during those three actions.